# Support log: three tickets from teams starting plugin CI

These tickets came from Claude Enterprise teams wiring CI to the Plugins API so that tagged builds are uploaded automatically.

**Ticket 1: "We can't upload builds into our Git-backed marketplace."**
Marketplaces synchronized from Git accept no uploads. The pipeline workflow needs an organization-owned plugin in a `manual` marketplace, and an Enterprise Admin API key with both `read:plugins` and `write:plugins`. This request lists the eligible marketplaces:

```
GET /v1/organizations/plugin_marketplaces?owner_type=organization&source=manual
```

**Ticket 2: "We created the plugin. Where did it go, and what is the version ID?"**
The team had called `POST /v1/organizations/plugins` without `marketplace_id`, which places the plugin in the library marketplace. Sending a marketplace's ID in that field selects a different one. The version ID they wanted was in the response as `latest_version_id`. That first build is also the served version from the start, so the ID should be stored. Being served is separate from being available: a plugin created through this API inherits its marketplace's default installation setting, `not_available` unless someone has set one.

**Ticket 3: "Our job hung waiting for the scan."**
The job looped without a deadline, and the API imposes none. The advice was to read

```
GET /v1/organizations/plugins/{plugin_id}/versions/{version}
```

once every 30 seconds, stop when `content_scan.status` is something other than `processing`, and give up after a self-chosen limit such as 15 minutes. About 1–2 minutes is enough for most scans. The loop also needs an exit for `content_scan: null`, which means the version was not scanned and there is no result to wait for.